"Noise bar first" means that a Claude cost-reduction search starts with a number for how big a delta must be to be believed. The number comes from repeat runs of the unchanged config and is settled before round 1. A tuned artifact that is itself a stochastic generation, such as a built index or wiki as opposed to a fixed prompt, needs one more measurement. Its build variance is measured with a no-change rebuild control before any edit is judged.